Detailed descriptions belong in every tool definition sent to the Claude API. A user-defined tool has a `name`, a `description` and an `input_schema`, and Claude relies heavily on the description to understand when the tool applies and how to use it. A good description states the trigger condition as well as the tool's function, and each property gets a description of its own.

```json
{
  "name": "search_database",
  "description": "Search the product catalog by keyword. Call this when the user asks whether an item is sold or in stock.",
  "input_schema": {
    "type": "object",
    "properties": {
      "query": {
        "type": "string",
        "description": "Keywords naming the product, e.g., blue hiking boots"
      }
    },
    "required": ["query"]
  }
}
```